If `onSessionJoin` never fires in a Zoom Video SDK app on Linux, and no other delegate callback does either, check whether the program waits in something like `while (running) { sleep(500ms); }`. That approach does not work, since event dispatching inside the SDK relies on Qt/GLib. The Zoom plugin for Claude replaces it by creating a loop with `g_main_loop_new(NULL, FALSE)`, adding `g_timeout_add(100, timeout_callback, loop)` with a callback that returns TRUE, and starting it with `g_main_loop_run(loop)`. Calling `g_main_loop_quit(loop)` stops this GLib main loop.